# A conversation about a quiet workspace

Two engineers are planning alerts for a Claude API workspace that runs a batch of work once a week and uses a customer-managed encryption key (CMEK). They have organization webhooks (beta) turned on.

**Ines:** If someone disables the key on Tuesday, `external_key.failed` pages us on Tuesday, right?

**Tomas:** Possibly not. Anthropic sends it when our key management service (KMS) keeps refusing the key, and it sees a refusal only when a request uses that key. With no requests, the event might not come.

**Ines:** What traffic does the usual timing assume?

**Tomas:** About one Messages API request a minute in each workspace that uses the key. At that rate it usually arrives within 30 minutes of the key being disabled or access being removed. Lighter traffic stretches that. Requests might even still succeed when it lands.

**Ines:** And the all-clear?

**Tomas:** `external_key.recovered` follows a failure event once the key works again when Anthropic uses it, usually about 30 minutes later at the same rate. Our schedule is a problem there. If nothing uses the key within about a day of the last refusal, Anthropic stops waiting for a success, and we might miss the event.

**Ines:** Can we at least fire a test event? And what if the KMS just times out?

**Tomas:** There's no test event. An outage or timeout isn't a refusal, so we might miss both events.

**Ines:** Then we need more signals.

**Tomas:** We alert on `cmek_key_disabled`, `cmek_key_network_blocked` and `cmek_key_unreachable` from the Messages API, and catch up on missed events at a regular interval. That also matters when keys at several organizations start failing at about the same time. The cause might be Anthropic or a cloud provider, and we might miss both events and the emails.